The owner of a small furniture workshop asked a freelance developer for a trend report tool, then asked how it would decide what to read. The developer had sketched a ranking function to sort links and pick winners.

That function is unnecessary when the web search tool and the web fetch tool are enabled in one Messages API request. With `claude-opus-5-6`, a request to find articles and analyze the most relevant one proceeds in four steps. Claude uses web search to find relevant articles, selects the most promising results, uses web fetch to retrieve their full content, and provides a detailed analysis with citations. Search supplies candidates, and fetch supplies the complete text. The Python SDK `tools` list looks like this:

```python
tools=[
    {"type": "web_search_20250305", "name": "web_search", "max_uses": 3},
    {
        "type": "web_fetch_20250910",
        "name": "web_fetch",
        "max_uses": 5,
        "citations": {"enabled": True},
    },
]
```